**Why a DM returns the Claude Tag admin settings link**

Per-channel settings, such as channel instructions, belong to channels, and a direct message with Claude has none. There is consequently no Configure page for Claude to point to in a DM. Claude sends a link to the Claude Tag admin settings, https://claude.ai/admin-settings/claude-tag, in its place. This is the reply you get from `@Claude !configure` in a DM. To reach a particular channel's Configure page, run the command in that channel.